Enterprise plan organizations that keep their code on a self-managed GitHub Enterprise Server instance can use those repositories with the public beta found at claude.ai/security. That beta is Claude Security, one of the features that supports GitHub Enterprise Server. While Claude Code's GitHub Enterprise Server connection is open to Team plans too, Claude Security's public beta is available for Enterprise plans.